# How local Claude Code protects data in transit and at rest

Claude Code runs on your own machine, but it sends data over the network to interact with the language model. That traffic includes every user prompt and every model output, and it is encrypted in transit with TLS 1.2+. Claude Code is compatible with most popular VPNs and LLM proxies.

Encryption at rest, meaning the protection of data while it is stored, depends on which model provider Claude Code uses.

| Model provider | Encryption at rest |
| - | - |
| Anthropic API | Infrastructure-level disk encryption with AES-256. Enabling Zero Data Retention means no server-side persistence. |
| Amazon Bedrock | AES-256 with AWS-managed keys. Customer-managed keys are available through AWS KMS. |
| Google Cloud's Agent Platform | Google-managed encryption keys. CMEK (customer-managed encryption keys) is available. |
| Microsoft Foundry | Depends on the deployment's hosting option, which is Hosted on Azure or Hosted on Anthropic. |

A Microsoft Foundry deployment that is Hosted on Anthropic routes its requests to Anthropic infrastructure, which uses AES-256 disk encryption. The provider name alone therefore does not settle the question for Foundry, and the hosting option has to be checked first.

Zero Data Retention (ZDR) is available to qualified accounts for Claude Code on Claude for Enterprise. It is not part of the standard Enterprise plan, and the account team enables it per organization after confirming eligibility.

Claude Code is built on Anthropic's APIs. The security controls for those APIs, including API logging procedures, are described in the compliance artifacts in the Anthropic Trust Center at trust.anthropic.com.